Before reusing files from an open-source project in her own fork, Mariam, a librarian who runs a makerspace evening, checks which terms apply to what. She has copied Anthropic's claude-desktop-buddy repository, which holds firmware for an ESP32 desk pet that connects to Claude, and she assumes that one license covers everything in it, including the frog animations.

That assumption is wrong for the animations. The GIFs in the bufo character pack, the folder `characters/bufo`, are not covered by the repository's MIT license. They come from the community bufo emoji set at bufo.zone. The pack's README states this exception and directs readers to the top-level `LICENSE` file. Mariam's next step is to open `LICENSE` at the root of the repository and read it, treating the frog GIFs separately from the MIT-licensed material.